Priya manages logistics software and has joined a hands-on session built on Anthropic's agent-sdk-workshop repository. She arrived with a specific agent in mind for her dispatch team, and none of the ready-made exercises resemble it. Bending one of them into shape would mean undoing choices that someone else made.

The workshop has an exercise, called a breakout, for people in her position: Freeform, subtitled "Build Your Own." It is a blank canvas that comes with the full component library, so Priya picks the tool categories (groups of tools such as `knowledge` or `schedule`) and sub-agents (helper agents such as `writer`) that her idea needs. She starts it from the repo root:

```bash
./workshop breakout freeform
```

The freedom costs extra work. Priya has to choose the components, write the system prompt and supply the data herself.